Reviewing a teammate's notes for their auto-parts lookup assistant, an engineer spots two different admin login lines and can't tell which one is right. Both are valid ways for `ant auth login` to request `org:admin`, the scope that lets a token manage a whole Claude Console organization:

```bash
ant auth login --profile admin --admin
ant auth login --profile admin --scope "org:admin"
```

With `--admin`, the CLI keeps the scopes that a sign-in normally asks for and adds `org:admin` to them. With `--scope "org:admin"`, the token manages the organization but cannot call Claude.

The first line is the standard admin sign-in. The second is the fallback for a sign-in that fails with `This organization doesn't allow signing in without an API key`: rerun the sign-in commands with `--scope "org:admin"` replacing `--admin`. Either way, the person signing in needs the admin role.